**First time building a hillclimb `state.json` by hand. How much do I have to fill in for each variant, and where can I explain why I made a change?**

Only `id` is required on a `Variant` in the `hillclimb/v2` schema, with values such as `"baseline"` or `"v1"`. Your reasoning belongs in the optional `change_rationale`, a markdown string that the report renders above the variant's diffs. Other optional fields include `label`, `description` and `target`, which names what was changed and must be `"system_prompt"`, `"skill"`, `"tools"` or `"code"`.

```json
[
  { "id": "baseline" },
  {
    "id": "v1",
    "label": "Tool wording",
    "target": "tools",
    "change_rationale": "Clarified **when** to call the lookup tool."
  }
]
```